**Q: I'm new to Cowork on our company's Team plan. It would save me time to give Claude access to all my work files at once and let it pick what it needs. Any reason not to?**

Yes: some of those files may hold sensitive information, and Cowork users on Team and Enterprise plans should avoid granting Claude access to such files. The concern is prompt injection. Cowork is agentic and can reach the internet, and Anthropic's safeguards, which include model training and content classifiers, don't bring the risk of an attack down to zero. Check what a set of files contains before you grant access, and leave out the ones with sensitive content.